A school timetable builder remains on a Claude model older than 4.6. Its developer wants the model to reason through room clashes before answering and drafts a PHP request granting 500 tokens for that.

For models older than Claude 4.6, extended thinking is turned on with a fixed budget, and two limits apply: `budgetTokens` must be at least 1024, and it must be less than `maxTokens`. A budget of 500 is under the minimum. With the Anthropic PHP SDK:

```php
$message = $client->messages->create(
    model: $olderModel,
    maxTokens: 16000,
    thinking: ['type' => 'enabled', 'budgetTokens' => 4000],
    messages: [['role' => 'user', 'content' => $classList]],
);
```

Here 4000 clears the floor and stays below 16000. The form does not carry forward: it is deprecated on Opus 4.6 and Sonnet 4.6, and returns a 400 on Fable and Mythos 5/5.1/5.2, Opus 4.7+ and Sonnet 5+.